A prefix pattern on a Claude Tag channel rule selects Slack channels whose names begin with certain characters, using `*` to stand for any run of characters. Write the separator into the pattern. `inc-*` picks up a channel named `inc-1234`, whereas `inc*`, with the hyphen left out, also catches `incoming-leads`. Since a rule grants its bundle to matching channels and can set their self-hosted environment, the looser pattern extends both to channels you may not have intended.